A marketing team wants more varied product slogans from `claude-opus-5-6`. With the Claude Messages API, the way to ask for that variety is in the words of the prompt:

```python
message = anthropic.Anthropic().messages.create(
    model="claude-opus-5-6",
    max_tokens=1024,
    messages=[{"role": "user", "content": "Write five slogans for a bicycle shop, each in a different style."}],
)
```

This Python SDK request steers by prompting alone. It has no `temperature`, `top_p` or `top_k`, the three parameters that should be omitted. On API version `2026-10-21` and later, sending one would return a 400 error on any model.